Setting up the Anthropic Terraform provider (beta) begins with two installs: Terraform at version 1.11 or later, and the `ant` CLI, the command-line tool whose `ant auth login` command signs you in at a terminal. A third requirement is conditional. When the configuration contains Managed Agents resources, such as agents or environments, the organization must have access to Claude Managed Agents. A configuration with no Managed Agents resources does not need that access.